Kwame, a product marketer, is preparing a three-month launch. He has two kinds of material for Claude: meeting notes and plans that grow weekly, and a fixed report format with brand guidelines that he uses for every launch. He is unsure where each belongs.

The growing material belongs in a Project, Claude's workspace for work that needs accumulated context. The fixed material belongs in Skills, which hold repeatable procedures that Claude should apply automatically, such as brand guidelines, an analysis framework or a report format.

Because his work benefits from both persistent context and standardized procedures, Kwame uses the two together. He uploads the notes to a launch Project, creates a skill for the report format, and requests status reports inside the Project, where skills also work. Skills require Code execution and file creation to be on, since they run in Claude's sandboxed computing environment.